**The `groups` list on Claude apps gateway upstreams**

`groups` is an optional list that can be set on an upstream of the Claude apps gateway, added in Claude Code 2.1.314. Its entries are IdP (identity provider) groups. Once an upstream has the list, the gateway sends only developers who belong to the listed groups to that upstream. The same limit applies on failover, so failing over does not bring in developers from outside those groups.